# Self-test: the `actor` field in the Safety Cases API

The Safety Cases API (beta, part of the Compliance API) returns each message flagged in a Safety Case together with `actor`, the sender that Anthropic recorded.

**1. How many senders can one message have on record?**
One at most. With no recorded sender, `actor` is `null`.

**2. On Claude Platform, a read returns an `api_actor`. What sent the message?**
A workspace key, identified by `api_key_id`. A service account would appear as a `service_account_actor` with `service_account_id`. A personal key or a user's sign-in would appear as a `user_actor` with `user_id` and `email_address`.

**3. True or false: on Claude Platform, a `user_actor` always includes an email address.**
False. `email_address` is `null` every time in an organization with no parent organization, and it may be `null` elsewhere.

**4. On Claude Platform on AWS, which field does AWS sign?**
`provider.signed_principal`, the ARN of the IAM principal. It is part of the `federated_actor` that names the AWS caller.

**5. On that platform, `subject` is a role session's ARN ending in a colleague's name. Does that prove who called?**
No. `subject` is the caller's identifier, but the caller might have picked the session name.

**6. What does `actor` hold on Claude Models on Google Cloud (Anthropic managed)?**
A `federated_actor` for the Google Cloud caller, with the caller's identifier in `subject` and the project's number in `provider.project_number`.

**7. Where do you learn which person typed the prompt?**
In your own logs. Even a `user_actor` points to an account, not to the author.